**Precautions for a bulk export tool**

*Asked before launch:* Our export tool is quick for small accounts and very slow for big ones. Claude will call it from code. What should we put in place?

*Answer:* Plan around the limit first. In programmatic tool calling on the Claude API, which runs on the code execution tool (`code_execution_20260120` or later), a call whose `tool_result` doesn't arrive within about 4 minutes raises a `TimeoutError` in Claude's running code. Two precautions are recommended:

- Implement timeouts in your own tool execution, so that a slow export is cut off on your side instead of outlasting the window.
- Consider breaking long operations into smaller chunks, for example one export call per month of data instead of a single call for everything.